Risk scores, cost structures, financial ratios and trade data are among the industry figures that a Claude user can reach through a marketplace plugin. The same plugin supplies statistics on revenue and employment, insights written by analysts, and further industry statistics beyond those categories. All of this is what the Claude marketplace listing for the IBISWorld plugin says it gives access to.